**Q: All our credential reminders are set for the Claude Enterprise MCP tunnel, which we deployed with Helm. Is that the whole maintenance story?**

Reminders cover expiry of the connect token, server certificate and certificate authority (CA), but two other jobs come up over a tunnel's life.

The first is changes. To deploy a new route or setting, you apply a change to the install. On Helm there's a condition to watch: if you must run at the tunnel client limit, change the rollout strategy. Helm commands use `values.yaml` and the name `mcp-tunnel` unless a step says otherwise or your install has another name.

The second is removal. When you retire a tunnel, remove it.